**When Claude in Slack forgets an earlier instruction**

You told Claude something in one Slack thread, and a later thread ignores it. The likely reason is that the remark was casual and Claude Tag didn't judge it worth keeping, since the choice of what to save is Claude's own. State outright that you want it remembered, with wording such as `remember for this channel: always post reports as a table`. You can check the result by asking what Claude remembers about that channel. The feature that holds these saved instructions is Claude Tag's channel memory.